Tessera AI, an enterprise transformation platform powered by Claude, gives a customer what its Claude Marketplace listing calls "one living map" of the company's systems. The map covers four kinds of material: code, configuration, master data and transactions. It spans SAP, Oracle, Workday and other systems. Tessera presents this capability under the heading "See your whole estate."